**`env` in the Python Agent SDK**

`env` is a `dict[str, str]` option of `ClaudeAgentOptions` in the Claude Agent SDK for Python, defaulting to `{}`. Its variables are merged on top of the inherited process environment. A settings file's `env` block can override the values passed this way. Setting `CLAUDE_AGENT_SDK_CLIENT_APP` in `env` identifies your app in the User-Agent header.

```python
from claude_agent_sdk import ClaudeAgentOptions

options = ClaudeAgentOptions(env={"CLAUDE_AGENT_SDK_CLIENT_APP": "my-app"})
```